Camera feeds work fine in the design-review app that Henrik wrote for an architecture studio, but when a colleague presents her desktop, his viewing window stays empty. He had copied his camera code and swapped in the user's share canvas.

The Zoom plugin's video-sdk/windows skill flags this mistake as critical in the Zoom Video SDK for Windows, because screen share subscription differs from video subscription. This call does not work for remote screen shares:

```cpp
// WRONG - This won't work for remote screen shares!
user->GetShareCanvas()->subscribeWithView(hwnd, ...);
```

The subscription must use the `IZoomVideoSDKShareAction` object, which represents one specific share stream and is passed to the `onUserShareStatusChanged` callback. Henrik should take the canvas from that object:

```cpp
IZoomVideoSDKCanvas* shareCanvas = pShareAction->getShareCanvas();
```

The reason, according to the skill, is that a user has one video stream but can have multiple share actions.